Month end at a small cleaning company means hundreds of bills, and the office manager doubts that any assistant could cope with the entire list at once rather than a handful of rows.

One Qonto customer tested exactly that, according to the Claude case study on Qonto. He manages 500-plus invoices a month for 550 clients, and he tried Qonto's operator agent on his whole billing file to see whether it could produce the batch in one shot. It could. When the case study was written, he was weighing moving his entire client base to Qonto.

The operator agent lives in the Qonto app, runs on Claude, and handles repetitive finance tasks. For invoicing, a customer drops in a CSV of clients, the agent drafts every invoice with the right customer and amount, and the customer confirms before anything is sent.